A per-session `.tar` file is how you preserve `/workspace` files through a database restore of self-hosted Claude Managed Agents. Make these archives before you start the sandboxes, because that step permanently deletes the `/workspace` files of sessions created since the backup, even with idle cleanup off. Those newer sessions are the ones at risk in a restore. A redeploy of 0.16.x or earlier widens the set: every session that ran after the upgrade is at risk, whenever it was created.